# Code review: a team launcher script for Claude Code

**Submitted change**

```bash
# Add one instruction on top of the standard behavior
claude --system-prompt "Explain each change in one sentence."
```

The author's description reads: "Adds our instruction. CLAUDE.md is already in the system prompt, so this sits next to it. I'll send a system reminder by hand if Claude needs more context."

**Comment 1: the flag doesn't match the intent.** `--system-prompt` replaces the system prompt, the instructions Claude reads before your conversation on every request. Those instructions cover tool use, safe behavior and response formatting. The code comment says "add", and the flag for adding is `--append-system-prompt`. The system prompt is also the first layer of the prompt cache.

```bash
claude --append-system-prompt "Explain each change in one sentence."
```

**Comment 2: the description misplaces CLAUDE.md.** CLAUDE.md files, which hold project instructions, are outside the system prompt, and so are the instructions of an output style. Claude Code passes both to Claude in the conversation, as system reminders. Please correct the description so that teammates don't look for CLAUDE.md in the wrong place.

**Comment 3: system reminders aren't user input.** A system reminder is a context message that Claude Code, acting as the harness around the model, adds to the conversation. You don't send one yourself. Claude Code inserts them as the session proceeds, such as when it starts or when a hook returns text, and Claude reads them together with what you type.

**Verdict.** Changes requested: switch the flag and rewrite the description.